An agency that builds support chatbots for retail brands keeps a checklist for setting up each new client on Claude Platform. Someone follows the steps manually, creating a workspace and configuring an agent, and the setups drift apart because nobody can review exactly what was done. The platform engineer wants the setup written in files that can go through code review.

The official Terraform provider, `anthropics/anthropic`, is made for this. It manages Claude Platform resources, such as workspaces and agents, as code. The management is declarative, meaning the engineer describes the resources that should exist instead of scripting a series of steps. With the provider, each client's workspace and agent become Terraform configuration that the team can read, review and keep alongside its other code, replacing the manual checklist.